Halfway through her paid month, a freelance translator named Yuki moves from Claude Pro up to Claude Max on the web. She is billed right away, and the figure matches neither plan's price.

She is looking at a plan change invoice. Upgrading a web-purchased Claude Pro, Max, or Ultra subscription in the middle of a billing cycle resets the billing cycle, and Anthropic invoices the change immediately rather than waiting for the next renewal. The charge is one full billing cycle of the new plan, less a prorated amount, meaning the share of value still unused in the old plan.

For Yuki, that is one full month of Max minus the unused value of her current Pro cycle. Her new cycle starts with the upgrade, and the reduction happens once: her next renewal invoice charges the full price of Max.